**Runbook: the plan for a Claude eval run has changed**

This runbook applies after the owner of a Claude-powered app has agreed to an eval run of N cases and R reps (repetitions per case). M is the number of cases in the pilot, the first timed run.

**Someone wants more cases or more reps.** An approved cost estimate covers the case count and rep count in its formula, and those counts are what you run. Going from 3 reps to 5, or from 80 cases to 100, means presenting a new estimate first.

**The scope line needs a new duration.** The short announcement reads "N cases × R reps on `<model>`, ~Z minutes". Recompute Z instead of adjusting it by feel:

```
Z = (pilot wall-clock) × (N cases / M pilot cases)
```

A 10-case pilot that took 7 minutes end to end gives 56 minutes for 80 cases and 70 minutes for 100.

**The set was trimmed to its top K cases.** The case count changed, so present the estimate again. From then on, each iteration round runs only the K cases. Plan two full-set runs as well, one on the baseline and one on the final winner. Keep K-case scores and full-set scores in separate comparisons, because they describe different populations.

**The app turns out to run on Vertex.** Token prices must be those of the app's actual provider. First-party Claude pricing fits first-party use only. For Vertex, Bedrock or any other provider, get the rate card from the owner and price the tokens from it.

**The full run has finished.** Find every place where the projected cost was written and replace it with the measured cost.